**I made 18 fields nullable for Claude Opus 4.8. Too many?**

Yes, by two. With structured outputs on Claude Opus 4.8, and on the other earlier models (Claude Mythos Preview and versions 5.5 or lower), one request may hold 16 parameters with union types, summed over all of its strict schemas. A union type is a parameter that uses `anyOf` or a type array. Allowing `null` puts a property in that group, so this field spends one of your 16:

```json
{ "middle_name": { "type": ["string", "null"] } }
```

Unions are especially expensive because they create exponential compilation cost. Keep `null` for the fields that your input can really lack, and give the remaining ones a single type.